**Moving Zoom cloud recordings into your own storage**

Compliance, cost management and integration with existing media workflows are the stated reasons for copying Zoom Meeting cloud recordings out of Zoom and into your own storage infrastructure. The copying can run automatically: webhooks announce recording events, the Zoom REST API supplies the files, and the destination can be S3, Google Cloud Storage, Azure Blob or a similar service. In anthropics/knowledge-work-plugins, the partner-built Zoom plugin covers this under its `general` skill, in the use case called Recording Download Pipeline.